**What's Claude Duet?**

Claude Duet is described by Anthropic, on the Claude download page at claude.com/download, as "A proactive AI agent for work." That one-line description identifies it as an AI agent, calls it proactive, and names work as its intended setting. The wording is Anthropic's own characterization of the product. Claude Duet appears on the same page that presents the Claude desktop and mobile apps, where it is listed after the Mobile entry about taking Claude anywhere and pairing with the desktop app.